**Q: I'm new here and don't run our infrastructure. My Claude Code cloud session wouldn't start and said `This runner couldn't read`. Did I break something?**

Probably not, but check which repository you chose. Your session runs in a self-hosted environment (public beta on Team and Enterprise plans), on a runner deployed inside your organization's network. The runner asked the git host for a repository using its own git credentials and got a not-found answer. Either the repository doesn't exist, or those credentials can't reach it.

If the repository doesn't exist, start a new session with the right one. If it exists, ask the runner's administrator to give the runner's git credentials read access to it, and then start a new session.